Code review with Claude Opus 4.8 rests on bug-finding ability that is meaningfully better than that of prior models: internal evals show higher recall (the share of real bugs reported) and higher precision (the share of reports that are real bugs). A caveat applies to existing pipelines. If the review harness, meaning the prompts and scaffolding around the model, was tuned for an earlier model, recall might come out lower at first. Such a dip is likely an effect of the harness and not a regression in capability.